Patent counsel at a hardware company suspects that a competitor's new device copies one of the company's inventions. He wants to test the suspicion against the patent's wording, piece by piece, and needs to know what to gather first.

He can use the `--patent` mode of the `/claim-chart` skill, part of the litigation-legal plugin in Anthropic's repository anthropics/claude-for-legal. This mode requires a patent number and at least one asserted claim. It has three sub-modes: `--infringement`, `--invalidity` and `--review`. His question fits the first:

```
/claim-chart --patent --infringement
```

The skill then tells Claude to do three things before mapping. It parses the asserted claims into elements. It flags disputed terms for construction, meaning interpretation of what those terms cover. It also applies any Markman order, the court's ruling on claim construction, if one exists in the case.